A laundromat chain's machine-monitoring agent gives up on the first network hiccup, so the developer wraps everything in an endless retry, which then spins forever on a wrong session ID. The Python reference client for Claude Managed Agents with async tools treats sending and reading separately. An open tool call waits until it gets an answer, so confirmations and custom tool results go out with extra retries:

```python
client.with_options(max_retries=100).beta.sessions.events.send(session.id, events=[reply])
```

The stream loop waits 1 second and reconnects when the stream fails or ends early. It re-raises an `anthropic.APIError` only for status 400, 401, 403 or 404:

```python
while True:
    try:
        with client.beta.sessions.events.stream(session.id) as stream:
            ...  # read history and stream; return when the turn is over
    except anthropic.APIError as error:
        if getattr(error, "status_code", None) in (400, 401, 403, 404):
            raise
    time.sleep(1)
```